`agent_with_overrides` names the variant of a session's `agent` field that changes configuration temporarily in Claude Managed Agents (beta). Ordinarily the model, system prompt and tools come from the agent object. With this form, a session can replace any of them, and the replacement applies to that session only. The form still depends on an agent that already exists, which in the Anthropic Java SDK is created through `client.beta().agents().create()`.